An operations lead sees a background job marked as stopped in a cloud session on her team's self-hosted runner. Nobody admits to cancelling it, and she wants her TypeScript Agent SDK app to log the cause.

The `SDKTaskNotificationMessage` that reports a background task's end has an optional `reason` field, available in Agent SDK v0.3.273 or later. It says why a resumed Claude Code process closed a task that belonged to an earlier process. The value `worker_restart` means the process running the task restarted in a Remote Control session or a cloud session, including one on a self-hosted runner. The `status` in that case is `"stopped"`.

```typescript
function logRestart(message: SDKTaskNotificationMessage) {
  if (message.reason === "worker_restart") {
    console.log(`Task ${message.task_id} stopped because its process restarted`);
  }
}
```

With that log line, she can separate restarts from other stopped tasks.